After his employer rolled out new managed settings, Omar hits two failures. Claude Code quits at launch and complains about a variable in his shell profile, and his Agent SDK application can no longer load an extra plugin folder mid-session.

Both come from `disableSideloadFlags`, the managed setting that rejects flags such as `--plugin-dir`. It also rejects plugin folders arriving by two other paths. When the `CLAUDE_CODE_PLUGIN_DIRS` environment variable names a plugin folder, Claude Code v2.1.280 or later exits at startup with an error that names the variable and says to unset it. Unsetting it fixes Omar's launch.

On v2.1.301 or later, an application that passes plugin folders to `reloadPlugins()` in the Agent SDK's `addPlugins` option sees that call fail with an error. The session keeps running with the plugins it already had.